Which model can a library-catalog assistant standardize on when each customer picks a different cloud? The vendor needs to tell Claude mid-chat that a patron has moved from the adult collection to the children's collection, and wants the same model everywhere.

The fitting feature is mid-conversation system messages, where a `role` `"system"` message is appended to `messages` and the top-level `system` field is left alone. Six models support it through the Messages API on Amazon Bedrock (bedrock-runtime), Claude Platform on AWS, Claude Models on Google Cloud (Google managed), and Microsoft Foundry under both Anthropic and Azure hosting:

- Claude Opus 5.5, Claude Opus 5 and Claude Opus 4.8
- Claude Sonnet 5.6 and Claude Sonnet 5.5
- Claude Haiku 5.5

On bedrock-runtime the calls must use InvokeModel, not Converse. On Claude Sonnet 5.6, a system message right after a question that asks for only a calculation's result can lead to a wrong answer.